**I set `ANTHROPIC_BASE_URL` so `ant` would talk to my self-hosted Claude Managed Agents server, then restarted Compose in the same window. Now readiness sits at `degraded` and every turn fails. I thought that variable only affected the CLI?**

It reaches the server too. Docker Compose passes the variable along when you run `docker compose up` in that terminal. With `ANTHROPIC_BASE_URL` set to `http://127.0.0.1:8400`, which is the server's own address, the server calls itself instead of the Claude API. The symptoms are a readiness check stuck at `degraded` or turns that all fail.

Switch to a terminal where `ANTHROPIC_BASE_URL` isn't set and run:

```bash
docker compose up -d
```

To avoid a repeat, use two terminals: one for `docker compose` commands, and another, with the variable exported, for the `ant` CLI.